Because the tools that a third-party connector exposes carry opaque prefixes that cannot be predicted, a pattern like `mcp__icapital__*` is a guess and should not be relied on to reach iCapital. The dependable places to find the real names are Claude's own list of tools and a `ToolSearch` run on the name of the platform. Whatever turns up is passed to the read dispatched for that platform. Anthropic's Claude for Financial Advisors plugin sets out this rule in alts-brief, its skill for preparing alternative-investment briefs.